**Native event coverage on Android with Zoom's React Native Meeting SDK wrapper**

Developers who expect Zoom's React Native Meeting SDK wrapper to deliver the same events on Android as native code should not count on it without custom extension work. The reason is that no events appear in the Android bridge's supported event set, although the plumbing for an event emitter is present. The partner-built Zoom plugin for Claude (anthropics/knowledge-work-plugins on GitHub) documents this in its "Deprecated and Contradictions Notes" as the item "Event model limitations".